**`--load-churn`**

`--load-churn` makes each worker in an MCP Inspector load run cycle through sessions: connect, make `--load-churn-calls` calls (default `1`), disconnect, repeat. That puts session setup, per-session state and large numbers of short-lived sessions under load, which is mostly what a server behind a gateway sees. `--load-connections`, by contrast, opens its sessions once and holds them. Churn works over HTTP and SSE only and can't be used together with `--load-connections`. Its sessions rely on stored credentials alone, so any sign-in is completed by the CLI's first connection.